When a "can we do this?" question comes up about a product launch, one Claude plugin triages it. That plugin also tests whether marketing claims are substantiated, measures launches against the framework the user works from, and learns what really blocks a launch at that particular company. Anthropic positions it as connective tissue joining a Product Review Doc to the launch itself, and its name in the Claude legal industry guide is Product Legal.